A batch for Claude Sonnet 5.6 can be created successfully and still return `errored` results. One cause is `max_tokens` above 128,000, which fails every request that exceeds it. Stay at or under that number, and split anything longer across multiple requests. Extended batch output isn't available for Claude Sonnet 5.6, so the ceiling stays the same even with the beta header `output-300k-2026-03-24`.